A graduate student applying for analyst jobs wonders why an investment firm would want a model that writes code, when she had pictured the work as reading reports and picking assets.

Anthropic's September 2023 announcement explained the reason in the case of Bridgewater Associates. The asset management firm seeks to understand the economy in a fundamental way by uncovering the cause-and-effect linkages that drive global markets. To reveal those relationships, its analysts spend significant time understanding and systematically stress testing hypotheses, often in code. An analyst might, for example, investigate the impact of the Federal Reserve's tightening by creating charts and tables to test hypotheses, synthesize findings and share research. At the time, Bridgewater's team was working with Claude on Amazon Bedrock, the managed service for Amazon Web Services customers, to make that process more efficient and scalable.